Priya maintains the assistant for a furniture retailer's support team. She is about to give it a new ability, and her instinct is to open the editor and start typing. A colleague asks whether she has first written down what the new piece is supposed to do.

Anthropic's single-agent-loop-kit repository on GitHub has a file for this moment: `skill/templates/tool_spec.md`. It is a template for specifying a tool that an agent can call, and its first instruction reads: "Fill this in before writing the code." The heading holds a placeholder for the tool's name:

```
# Tool: `verb_noun`
```

Priya replaces `verb_noun` with a name made of an action and the thing it acts on, completes the fields below the heading, and only then writes the code. The kit is a reference implementation that is not maintained and does not accept contributions.